A presentation specialist inherits a deck stitched together from several older ones. The figures agree, yet the slides look uneven, and she wants a list of what to inspect. The visual and formatting QC (quality control) step of ib-check-deck, a skill in the Pitch Agent plugin of Anthropic's anthropics/financial-services repository, supplies one. It has Claude run standard visual verification checks on each slide, looking for missing chart source citations, missing axis labels and typography inconsistencies. It also looks for number formatting drift, such as 1,000 and 1K appearing within the same deck, for date format drift, and for gaps in footnotes and disclaimers.